*In most libraries I've used, a `validate` method returns void or a boolean. So with the Anthropic Java SDK I need a temp variable, a validate line, and then carry on, correct?*

No extra line is needed. `validate()` chains directly onto the call, and what comes out can be assigned to a `Message`:

```java
import com.anthropic.models.messages.Message;

Message message = client.messages().create(params).validate();
```

That call checks upfront that the response is completely well-typed. If you would rather declare the check as part of the request, give `create()` a second argument built with `com.anthropic.core.RequestOptions`:

```java
import com.anthropic.core.RequestOptions;
import com.anthropic.models.messages.Message;

Message message = client
    .messages()
    .create(params, RequestOptions.builder()
        .responseValidation(true)
        .build());
```

Here `params` is your `MessageCreateParams` instance.